**Linking a component to its data in the email agent demo**

A chart or table in the Claude Agent SDK email agent demo has to know which stored UI state it draws from. The demo's undated design proposal handles this with a `stateId` string that appears in two TypeScript types. One describes the component itself and adds `id`, `name` and an optional `description`; that is `ComponentTemplate`. The other has no name or description and pairs `stateId` with `instanceId` and `componentId`; that is `ComponentInstance`. Both types are proposed, not confirmed as built.

```typescript
interface ComponentInstance {
  instanceId: string;
  componentId: string;
  stateId: string;
}
```